A publisher of sheet music runs its catalog assistant on Microsoft Foundry and has acquired a smaller firm whose assistant calls Amazon Bedrock's bedrock-runtime through the Converse API. Both assistants have too many functions, and the team wants on-demand loading in each.

Claude Platform's tool search tool, which lets Claude search a tool catalog and load only what it needs, is stable on these platforms:

- Claude API
- Amazon Bedrock
- Claude Platform on AWS
- Microsoft Foundry
- Claude Models on Google Cloud, both Anthropic managed and Google managed

The Foundry assistant can adopt it where it is. The acquired assistant needs a change first: on bedrock-runtime, tool search is stable through the InvokeModel API and isn't available through the Converse API, so those calls have to move to InvokeModel. Each assistant also needs a Claude 4.5 or later model.